**I added myself to one workspace's Email recipients on Claude Platform on AWS. Am I now told about every spending stop?**

Only about that workspace's own spend limit. The audience depends on what stopped the requests:

| What stopped requests | Who is emailed |
| --- | --- |
| Usage tier's spend cap | Organization's **Email recipients** and the AWS Marketplace sign-up address |
| Organization spend limit | Organization's **Email recipients** only |
| Workspace spend limit | That workspace's **Email recipients** (the organization's if it has none) and the AWS Marketplace sign-up address |

To hear about tier cap and organization limit stops, get your address into **Email recipients** under **Organization limit**. The sign-up address misses exactly one notice, the one for an organization spend limit.